For a customer-managed key (CMEK) to let Anthropic decrypt data on Claude Platform, the key management service that holds it has to be reachable. A CMEK is your own key in AWS KMS, Google Cloud KMS, or Azure Key Vault, offered through Enterprise Frontier Safeguards (beta) or Enterprise Data Controls. Once the key stops working because that service is unreachable, Anthropic can't decrypt what the key protects until the service can be reached again. Data already stored is unchanged in the meantime.